**Passing validation when submitting a Claude plugin**

Four things get checked when a Claude plugin is submitted to Anthropic's directory: the manifest, the README, the license, and the scripts. The developer portal runs that validation. To satisfy the README check, write 40 words or more. To satisfy the license check, supply one of two options: set `license` in `plugin.json` (for example `"license": "MIT"`) or add a file named `LICENSE`. Building with these checks in mind helps validation pass the first time.